A math-contest practice site calls Claude Opus 5 with no `thinking` field and retries declined problems on Claude Opus 4.8 in its own code. The developer finds that the retried answers come without thinking. She adds a thinking setting to the retry alone, and her credit token, which redeems fallback credit, no longer matches.

Two rules explain this. Claude Opus 4.8 runs without thinking when the request has no `thinking` field. A retry that carries a credit token must also match the refused request, and introducing the setting only on the retry fails that match.

The fix is to put the setting on the first request too:

```json
{"thinking": {"type": "adaptive"}}
```

With it on both the Claude Opus 5 request and the Claude Opus 4.8 retry, the fallback model keeps thinking and the field matches.